**The `/status` command in Claude Code**

`/status` is a Claude Code command that shows which Claude model is currently in use. You can run it at any time during a session. It pairs naturally with `/model`, the command for switching models: after choosing a new model from the `/model` menu, running `/status` lets you confirm which model the session has.

```text
/status
```